**A 400 error from an oversized advisor cap**

A request to the Claude Messages API returns a 400 error when the advisor's per-call cap exceeds what the chosen advisor model can output. Anyone setting a very large number "to be safe" should compare it with that model's own output cap. There is a floor as well, since the smallest allowed value is 1024, so a cap of 512 is out of range. Both bounds apply to the `max_tokens` field on the definition of the advisor tool (`advisor_20260301`, beta), which lets an executor model consult a more capable model.